So that a trademark triage built on default assumptions is visibly marked as such, the tag `[PROVISIONAL]` goes on each finding block and on the reviewer note. The output then finishes by directing the user to `/ip-legal:cold-start-interview`, which takes about 2 minutes and leads to results calibrated to the user's own playbook, jurisdiction and risk appetite. Both steps are instructions for provisional mode, which starts when the user says "provisional," in the `/clearance` skill of the ip-legal plugin in Anthropic's claude-for-legal GitHub repository.